# Worked Example: Recording a Whole Zoom Video SDK Session and Converting It to WAV

A developer using the Zoom Video SDK on Windows wants one audio file that covers an entire session. The raw audio capture guide in the Zoom plugin (from Anthropic's knowledge-work-plugins repository) names `onMixedAudioRawDataReceived(AudioRawData* data)` as the best callback for that job, since it delivers every participant's audio mixed into one stream.

**Reading the data.** `AudioRawData` is the object that carries the audio. The guide's `AudioCapture` class reads four values from it and writes the samples to a file opened in binary mode:

```cpp
char* buffer = data->GetBuffer();
unsigned int length = data->GetBufferLen();
unsigned int sampleRate = data->GetSampleRate();
unsigned int channels = data->GetChannelNum();

if (m_outputFile.is_open() && buffer && length > 0) {
    m_outputFile.write(buffer, length);
}
```

`GetBuffer()` supplies a `char*` to the PCM samples (uncompressed audio), and `GetBufferLen()` reports as an `unsigned int` how many bytes that buffer holds. The other two calls, both returning `unsigned int`, describe the format: `GetSampleRate()` is usually 32000, and `GetChannelNum()` is 1 for mono or 2 for stereo.

**Converting the file.** Suppose the callback reported 32000 Hz and one channel, and the output went to `audio.pcm`. The conversion command is:

```cmd
ffmpeg -f s16le -ar 32000 -ac 1 -i audio.pcm output.wav
```

Here `-f s16le` stands for signed 16-bit little-endian PCM, `-ar 32000` matches the 32000 Hz sample rate, and `-ac 1` selects mono. Had `GetChannelNum()` returned 2, the developer would write `-ac 2` for stereo.